**Q: We run Claude Fable 5.1 in production. Can we just swap the model ID to `claude-fable-5-2`, or will something break?**

Check four changes first:

1. **Prefix checks.** The API tests whether anything before a thinking block changed since it was produced. On Claude Fable 5.2, a failed check returns a 400 error.
2. **Thinking blocks.** Most models can't read those from Claude Fable 5.2. Switching back to Claude Fable 5.1 drops them with no error.
3. **Computer use.** The earlier `computer_20251124` tool returns an error on every platform except Amazon Bedrock.
4. **Advisor tool (beta).** When Claude Fable 5.2 is the executor, the model receiving the advice, its advisor must be Claude Fable 5.2 or Claude Mythos 5.2.